**Checking on a quiet Claude without interrupting it in Claude Tag**

When Claude has gone silent, you may want to know whether it is still on the task before sending a follow-up or running `!restart`. Claude Tag has a check that leaves ongoing work untouched and isn't treated as a new request. The answer comes as a brief note shown to you alone, so nobody else in the conversation sees it. Send `@Claude !status`, with no extra words, to get it. Slack Connect channels, those shared with another company, don't support `!status`.